`header_names` is an array of strings in the Claude API's telemetry destination response. It lists the names of the request headers registered for the destination, which are sent with every delivery to the OpenTelemetry endpoint. Only names appear: header values are write-only, and the API never returns them, including in the response to `POST /v1/organizations/telemetry_destinations`.

```json
"header_names": [
  "string"
]
```